**Rebuilding history by hand in a fantasy-football agent**

Each time Claude asks for player statistics, a fantasy-football agent runs the lookup and builds the next request from scratch, keeping just the tool call and its result. That worked until the developer decided Claude should reason about lineup choices too.

With thinking in use, this cycle of request, tool call and result (the tool loop) follows extra rules on the Claude API. There are specific thinking-related blocks that the application sends back, so a history builder that keeps only calls and results has to be revised. Where thinking appears in the loop is also documented, and the response parser should follow those rules. The Thinking with tool use reference on Claude Platform identifies the blocks to send back and the points at which thinking shows up.